One helper function fetches every attachment in a real-estate brokerage's listing tool, whatever its origin. Floor plans from chat messages arrive, project documents arrive, and some generated brochures arrive, but other brochures fail with a 400.

The helper calls the Compliance API file endpoints, `/v1/compliance/apps/chats/files/*`. They accept the IDs in a chat message's `files` array and the IDs of project files, including `claude_proj_file_...` IDs. A message's `generated_files` array, however, holds IDs in two forms. The file endpoints accept `claude_file_...` and reject `claude_gen_file_...` with an `invalid_request_error`:

```text
Invalid claude_file_id format: 'claude_gen_file_01TbR8wAcCeFhJkLnPqStUvX'
```

That split explains why only some brochures loaded. The fix is to route by array: for content or metadata, every ID from `generated_files` goes to the generated-file endpoints (`/v1/compliance/apps/chats/generated-files/*`), which accept both forms, while `files` entries and project files stay on the file endpoints.